An empty reply that still shows up on the bill has a simple explanation on Claude Sonnet 5.6. The model's thinking is charged as output, and it draws on the same output limit as the answer, so the limit can run out before the first word of text. That limit is the Messages API's `max_tokens` parameter (Java and PHP: `maxTokens`; C# and Go: `MaxTokens`). Code can recognize the case by checking the response for `stop_reason: "max_tokens"`.